# How to add a section to a Skills Cookbook notebook

The Skills Cookbook in `anthropics/claude-cookbooks` teaches document generation with Claude's Skills through three notebooks. The project notes in its Claude Code guide, `skills/CLAUDE.md`, recorded Notebook 1 as complete and tested, with file downloads working. Notebook 2, Financial Applications, was the next priority, and Notebook 3, Custom Skills Development, was planned to follow it.

**Write the section.** The guide sets out five steps:

1. Follow the structure already used in `01_skills_introduction.ipynb`.
2. Include a setup cell with the imports and beta headers.
3. Show the API call, the response handling and the file download.
4. Add examples of error handling.
5. Update the checklist in `docs/skills_cookbook_plan.md`.

**Supply data if the section needs it.** Put realistic financial data in `sample_data/`, as CSV when it is tabular and JSON when it is structured. Include headers and proper formatting, reference the file from the notebook with pandas, and keep its size under 100KB.

**Warn readers about the wait.** Creating a file takes longer than a typical API call, and a reader may conclude that the cell has frozen. Place a clear timing note ahead of each cell that creates a file. The guide's sample reads:

```markdown
**⏱️ Note**: Excel generation typically takes 1-2 minutes.
Be patient - the cell will show [*] while running!
```

The guide also marks it as important to keep examples simple and focused.